**Q: So I built a little chat app on Claude, nothing fancy, and my friend typed "What's the weather in San Francisco, California?" Claude apologized and said it doesn't have up-to-date weather information. Did I break something?**

Nothing is broken. Current weather is real-time data, and Claude has no access to it unless your app gives it tools. Without them, Claude has to reply with something like "I'm sorry, but I don't have access to up-to-date weather information." That reply frustrates people, since Claude could help if it had the current data. The fix is tool use, where Claude asks your app for outside data and your app provides it.